**Release checklist: raising effort on a research agent that narrates its work**

A team runs a literature-search agent on Claude Opus 5.6 through the Claude API and plans to raise its effort setting. The product has a side panel of progress updates, the brief notes that Claude writes between tool calls. The feature is in beta. It gives users a view of the agent's activity without exposing Claude's reasoning.

1. **Expect a thinner panel.** Claude Opus 5.6 writes progress updates less often at higher effort, so the panel will have fewer notes to display. Compare a few runs at both settings before the release.
2. **Confirm that the request still returns text.** It needs `display: "updates"` in the thinking configuration and the `thinking-display-updates-2026-08-18` beta. Under the default, `"omitted"`, update blocks are empty, and the panel has no update text to show.
3. **Check where short remarks go.** On Claude Opus 5.6, notes longer than a sentence or two are progress updates, and shorter remarks stay `text` blocks. A panel that reads only `thinking` blocks leaves those remarks out.
4. **Pick a remedy if the notes are too sparse.** There are two. The team can request updates in the system prompt, or it can follow Anthropic's example "Reminding a quiet agent to send progress updates". In that example, the application sends a turn-scoped system message that asks Claude for an update.
5. **Account for tokens.** Each note counts toward `usage.output_tokens` at its full length, although the returned text is a summary. The note isn't part of `thinking_tokens`.
6. **Test the gaps.** Claude can skip the update before any tool call, and an update block can be empty. The panel should render nothing for an empty block.